Priya is in-house M&A counsel at a manufacturer that is selling a subsidiary. Diligence is finished, and she must now turn the findings into the list of important contracts that gets attached to the purchase agreement. The material-contract-schedule skill does this job. It belongs to the corporate-legal (Corporate Counsel) plugin in Anthropic's claude-for-legal GitHub repository.

The skill builds the material contracts disclosure schedule from diligence findings. It applies the purchase agreement's own definition of "Material Contract" to decide which contracts belong, and it follows the agreement's schedule format for the layout. Priya starts it with `/material-contract-schedule`. The Corporate Counsel plugin treats every output as a draft for attorney review and not as a legal conclusion, so she still reviews, verifies and decides before the schedule is delivered.